**Q: Can one request cache more than one thing, like both my tools and my system prompt? And does sequence matter?**

Yes to both. A single Claude API request can contain multiple cache breakpoints, which are the points you mark with `"cache_control": {"type": "ephemeral"}` for prompt caching. You can, for instance, mark the last tool in your tools list and also mark the system prompt's text block.

The order matters, and it runs like this:

1. Tools, if you provide them
2. System prompt, if you provide one
3. Messages

Because tools come first, a changed system prompt with unchanged tools gives a partial cache read for the tools plus a cache write for the new prompt, provided the tools alone reach the minimum length.